**Q: I saw an MCP authorization request where `client_id` was a full web address. I thought client IDs were always issued by the server. Is that a bug?**

It is intended. That client is using OAuth Client ID Metadata Documents, one of the registration mechanisms in the MCP authorization specification (version 2026-07-28). The client's identifier is an HTTPS URL, such as `https://app.example.com/oauth/client-metadata.json`, and that URL points to a JSON document containing the client's metadata, including its name and redirect URIs. The authorization server can fetch the document to learn about the client. The design addresses a common situation in MCP, where servers and clients have no pre-existing relationship.